Replacing an old Haiku model name in code starts with knowing which names no longer work on Anthropic-operated platforms such as the Claude API. Retirement came on February 19, 2026 for `claude-3-5-haiku-20241022` (deprecated December 19, 2025) and on April 20, 2026 for `claude-3-haiku-20240307` (deprecated February 19, 2026). Two fully supported, Active Claude Haiku models are listed. A tentative retirement not sooner than October 15, 2026 goes with `claude-haiku-4-5-20251001`, and one not sooner than October 7, 2027 goes with `claude-haiku-5-5`.